Hikers asking a trail-conditions app about closures got answers from distant regions and from long forum pages. The developer's workaround was to switch off the agent's web access entirely, which left it with nothing current to report:

```json
{
  "type": "agent_toolset_20260401",
  "configs": [
    { "name": "web_fetch", "enabled": false },
    { "name": "web_search", "enabled": false }
  ]
}
```

Claude Managed Agents (beta, header `managed-agents-2026-04-01`) allows a narrower setup. The same `web_search` and `web_fetch` entries in the `configs` array of `agent_toolset_20260401`, the built-in toolset, also accept domain lists, a cap on fetched content and a search location. The developer can leave both tools enabled, control which sites they reach, limit how much content a fetch brings in, and localize search results to the app's region.

On Amazon Bedrock, the web fetch and web search tools aren't available. For web search there, an agent can use AWS's Web Search Tool through Amazon Bedrock AgentCore Gateway.